# Four mistaken assumptions about reports by project and project tag

Developers new to Usage and Cost Analytics API reports on claude.ai projects often carry in beliefs that do not hold. A project tag, in what follows, is a key-and-value label on a project, such as `cost_code` set to `CC-4410`.

**"Any organization can group by project."** Grouping by project and grouping by project tag are beta features limited to Claude Enterprise organizations that have access to project tags. A Claude Console organization breaks down cost by workspace instead.

**"A month that reconciles is closed."** The rows can add up to the month's total and still change afterward. A past month's total for a project or tag value can shift, and no fixed date marks it as final. The practical response is to save each month's report, request the same month again later, and compare the rows.

**"Claude verifies that work was filed under the right code."** It does not check that work belongs to its project or tag. People pick the project they work in and the tags that project carries, so both are self-reported.

**"One paging loop fits every call."** All of the calls are repeated with `page` set to the response's `next_page` value, but they end differently. The cost report is complete when `has_more` is `false`. Get Chat Project Usage and Get Project Usage, the Claude Enterprise Analytics API endpoints that turn project IDs into names, are complete when `next_page` is `null`. The SDK and the `ant` CLI can do the paging in both cases, so the difference matters mainly for cURL or other hand-written requests.